In its default workflow, the PDF Viewer plugin's `/pdf-viewer:annotate` command separates proposing annotations from applying them. Claude is first told to describe its plan to the user, as in the command's example: "I'll highlight the termination clause on page 2, add a note 'Review 30-day window' next to it, and stamp page 1 as DRAFT. Sound good?" On approval, Claude is to make an `interact` call with batched commands, namely `add_annotations` plus `get_screenshot` of the affected page.